A reply covering many moderated messages may run longer than a verdict on just one, so batch content moderation with the Claude API might need more room for output. In Anthropic's Python examples using `claude-haiku-4-5-20251001`, a limit of 200 tokens is set for `moderate_message_with_definitions`, which assesses one message, whereas `batch_moderate_messages`, which assesses a whole batch in one call, gets 2048. Each model also has its own ceiling on output tokens, worth checking before raising the value. The setting to increase in `client.messages.create` is `max_tokens`.